The simple custom tool streaming loop for Claude Managed Agents in Python answers only `agent.custom_tool_use` events, the calls to tools that the developer's own code executes. It has no branch for built-in tools or MCP tools. When the agent's built-in or MCP tool calls can pause for approval, the developer adds a separate `ask` branch to the loop so those paused calls get an answer.